**Reviewed once, done forever?**

*My mental model: in self-hosted Claude Managed Agents, risk detection reviews a session one time and never touches it again. We have sessions that stay active across several days, so I want to be sure.*

That model is off. The daily risk detection check covers changed sessions as well as new ones. If a session changes after a check, it counts as changed since the last check and falls within the next daily check. A session that keeps changing day after day can therefore come up in several checks. This affects cost, because each review calls Claude Haiku 5.5 through your server's inference provider and the provider bills you for those calls. Include those multi-day sessions when you estimate daily volume.